**How much is tested without a real backend**

Unit test coverage differs among the Claude Agent SDK's example transcript stores for TypeScript. An in-process mock stands in for the backend in the S3 adapter (built on `@aws-sdk/client-s3`) and in the Redis adapter (built on `ioredis`). The Postgres adapter, which uses `pg`, has unit tests for its constructor alone. To test against a real service, set the variables that unlock the live tests: `SESSION_STORE_S3_*` for S3, `SESSION_STORE_REDIS_URL` for Redis, or `SESSION_STORE_POSTGRES_URL` for Postgres. This applies to the reference `SessionStore` adapters.